After finding more than one Claude Code installation and keeping the recommended native install, you clear npm leftovers according to their type. A legacy local npm install sits in the `.claude/local` folder of your home directory: delete it with `Remove-Item -Recurse -Force "$env:USERPROFILE\.claude\local"` in Windows PowerShell, or with `rm -rf ~/.claude/local` on macOS/Linux. A global npm install is a package that npm itself takes out, using `npm uninstall -g @anthropic-ai/claude-code`.